A person who wants to put Claude to use in day-to-day work can follow a 2.5-hour path in Claude Academy that starts at the very first conversation. From there it teaches how to prompt effectively and how to work with projects, artifacts, skills and connected tools. This course of 13 lessons and 1 quiz is named "Claude 101".